Two colleagues at a publishing house send their help desk different complaints. One can't find Google Drive anywhere in her Claude connector menu. The other sees Slack, but one of its tools is gray.

Both work under a Claude Enterprise plan with their roles set to "Custom," and the two symptoms point to different levels of restriction. When a whole connector is blocked for a member's role, it doesn't appear in the connector menu at all, which explains the missing Google Drive. When only one tool on a visible connector is blocked, that tool is grayed out in the member's connector settings with the message "This tool is not enabled for your role. Contact your administrator."

To resolve either ticket, the administrator reviews the Connectors tab of the role editor and the organization-wide tool policy under Organization settings > Connectors.